**Q: Where can I see which managed settings entries Claude Code rejected? Some of our runs are non-interactive.**

Claude Code reports dropped managed settings entries in three places. An interactive session opens with a startup dialog that lists the invalid entries. A non-interactive run with `-p` prints a summary to stderr, so capture that stream in your scripted runs. The third place is the `claude doctor` command, which lists every invalid entry together with its source and its field:

```bash
claude doctor
```

Because it names both the source and the field, `claude doctor` tells you which managed source to edit and which key in it needs fixing.